**Can the interactive widget from an MCP server I added myself actually do anything, or is it display-only? I'm on Claude Desktop on 3P.**

It can call tools. Some MCP servers return an MCP App, an interactive widget that Claude Desktop renders in place of a plain-text tool result. In Claude Desktop on 3P, the widget of a local MCP server that you added yourself is able to call tools, whether you added that server under **Settings > Developer** or installed it as an extension.

Your organization's settings still limit those calls. Claude Desktop refuses a widget's call to any tool that the organization blocks. For a tool that the organization sets to `ask`, version 20.3155.0 or later asks you about each call, while earlier versions refuse it without asking.